**`param.SetJSON(params, b)` is what I wrote, struct first. Have I got the arguments backwards?**

Yes, and the struct has to be passed by pointer. In the Anthropic Go SDK, `param.SetJSON` takes the raw JSON bytes as its first argument and a pointer to the parameter struct as its second:

```go
import "github.com/anthropics/anthropic-sdk-go/v2/packages/param"

param.SetJSON(b, &params)
```

Here `b` holds the stored JSON and `params` is, for example, an `anthropic.MessageNewParams`. The function lives in the `packages/param` package shown in the import, separate from the main `anthropic` package. It requires SDK v1.20.0 or later. Its purpose is to attach raw JSON to a request struct; for `MessageNewParams`, that JSON is then sent in place of the struct's body fields.